**A workspace cap is an extra check**

Ingrid administers Claude access for a research lab. She gave one group's workspace its own input-token cap and told the group that this number was now the only one that mattered for them. A researcher asked whether the lab-wide limit could still stop their requests.

It can. With the Claude API's Set Workspace Rate Limits endpoint (beta organization API), a workspace limit of type `input_tokens_per_minute` or `input_tokens_per_minute_cache_aware` applies alongside the organization's limit, not in place of it. The first type counts all input tokens including cache reads, and the second leaves cache reads out, but neither one replaces the organization's limit. Ingrid's researchers have to stay within both the workspace value that she posted to `/v1/organizations/workspaces/{workspace_id}/rate_limits/{rate_limit_id}` and the organization's limit.